Rollout is planned for Monday at a logistics company, where an identity administrator wants developers to update Claude Code without being locked out of their Vertex AI sign-in.

One task has to come first. Claude Code 2.1.345 (December 10, 2026) carried a change for Workforce Identity admins: before people update, the admin must register with the identity provider the redirect address that ends in:

```
/gateway-sign-in/callback
```

If the address isn't registered, people can't sign in. The same release added Workforce Identity (Vertex AI) sign-in to `/login` for organizations managed in Anthropic's Enterprise Admin Console, where it replaces gcloud. The administrator should add the redirect address at the identity provider first, and only then tell the developers to update.